**Q: I sent a few requests through the Anthropic API yesterday that I'd rather not have on record. Can I ask Anthropic to wipe just those?**

No. For paid API customers, Anthropic does not support ad hoc deletion, meaning one-off removal, on request, of particular data that you sent through the Anthropic API. That covers your case of picking out a few requests from yesterday.

Two related points may help. Anthropic publishes separate information on its data retention practices, which is where to look for how data sent via the API is kept. Anthropic also does not use API data for training, unless you have an agreement with Anthropic that states otherwise.